**Q: I remember hearing that Cursor got started around the end of 2022, betting that models would take over how software gets made. Do I have that right?**

Yes, that matches what co-founder Michael Truell told Anthropic in a customer Q&A. His words were: "We started working on Cursor at the end of 2022, and the premise was that eventually all of software was going to flow through models." So the founding idea behind Cursor, the AI coding platform, was a long-term bet about AI models becoming the path for all software. Truell added that the team was "very scrappy" back then and was using some other models, not Anthropic's, by default.